The Events extension (`io.modelcontextprotocol/events`) of the Model Context Protocol exists only on the 2026-07-28 protocol and later. For that reason, the MCP Inspector CLI methods `events/list` and `events/poll` need `--protocol-era modern`, or a catalog entry that sets `protocolEra: "modern"`. If the connection is a legacy one, or the server doesn't advertise the extension, either method fails with exit `1` and code `events_unsupported`, and nothing is sent.

```bash
mcp-inspector --cli https://example.com/mcp --protocol-era modern --method events/list
```